Someone on a pet-care advice app emptied and removed the wrong Amazon S3 bucket, and the developer's quick idea is to make another one with the identical name so that every setting lines up again. The Claude Console still shows the old entry under **Storage destinations**.

The name shouldn't be reused. The deleted bucket was customer-owned storage for Enterprise Frontier Safeguards (EFS), a beta feature of Claude Platform, and a workspace had used it. As long as its storage destination is listed, the bucket must not be created again under the same name.

The developer sets up a new bucket with a new name instead, then selects it for the workspace under **Sealed Safety Data storage** in the Claude Console. If Anthropic has been unable to write for more than about an hour, the Anthropic account team should be told at once.